`max_tokens` is involved in two 400 validation errors on the Claude API. The first occurs when its value exceeds the model's limit. The second arises in extended thinking, when `budget_tokens` is equal to or greater than it:

```text
budget_tokens >= max_tokens  ->  400
```

On Claude Opus 5.6, Claude Sonnet 5.6, Claude Opus 5.5, Claude Opus 5, Fable 5/5.1/5.2, Opus 4.8 and Opus 4.7, `thinking: {type: "enabled", budget_tokens: N}` is removed and returns 400; use `thinking: {type: "adaptive"}`.